Oluwaseun has just cloned a repository and been told to get the company's new Kubernetes platform standing on AWS, with nothing yet in place. The platform is Eksplane, and the Eksplane plugin listed in the Claude marketplace includes a `setup` skill for this starting point. It installs the Eksplane AWS/EKS platform from a fresh checkout. The areas it covers are account prerequisites, cluster configuration, the network, the bastion and the private cluster. It is meant for people who want to set up, install or bootstrap the platform. When the cluster exists, Oluwaseun can turn to the plugin's `add-environment` skill for environments such as `dev` or `staging`.